Marco supports the Macs at a design agency. A designer's Claude Desktop shows an inference setup that doesn't match what Marco remembers testing on that machine, and he needs to know where the app looks for its settings and which place wins.

On macOS, Claude Desktop reads configuration from three locations, in this order of precedence:

| Source | Path | Precedence |
| - | - | - |
| Machine profile | `/Library/Managed Preferences/com.anthropic.claudefordesktop.plist` | Highest |
| User profile | `/Library/Managed Preferences/<user>/com.anthropic.claudefordesktop.plist` | Middle |
| Local (user) | `~/Library/Application Support/Claude-3p/configLibrary/` | Lowest |

A machine profile is one that the MDM (device management tool) installs for the whole computer, and a user profile is installed for one account. Marco checks the machine profile path first because it ranks highest, then the folder named after the designer's account, and the local `configLibrary/` folder last.